Four sets of Auto mode rules come together on a device running Claude Desktop on 3P (third-party mode): the app's, the user's, those in the device's Claude Code managed settings, and the organization's. A block written under `soft_deny` can be lifted by an `allow` line, while a block written under `hard_deny` cannot be lifted that way. An administrator who wants a rule that no `allow` line overrules therefore puts it in the `hard_deny` list of the organization's key, `autoModeRules`, supported since version 6.28899.2.